**I set `allowed_hosts` in my MCP Python SDK server, so only the people I allow can call my tools and I can skip sign-in. Correct? Also, why do examples list the hostname twice?**

That's a misreading. `allowed_hosts`, a setting of `TransportSecuritySettings`, holds your MCP server's own public hostname, not a list of callers. The SDK refuses any request addressed to a different name, but who may call the tools is still decided by sign-in. The hostname appears twice because the `:*` ending matches any port number, and the SDK's deployment guide says to include the public hostname both with that ending and without it:

```python
security = TransportSecuritySettings(
    allowed_hosts=["rooms.example.com", "rooms.example.com:*"],
)
```